**`left_click`, `right_click`, `middle_click` and `double_click`**

`left_click`, `right_click` and `middle_click` are computer toolset actions in the Claude beta Messages API that click the left, right or middle mouse button respectively. `double_click` double-clicks the left button. All four act at the specified (x, y) pixel coordinate, and they use the current cursor position if `coordinate` is omitted. Each action name pairs with an input type:

```
left_click     BetaComputerLeftClickInput
right_click    BetaComputerRightClickInput
middle_click   BetaComputerMiddleClickInput
double_click   BetaComputerDoubleClickInput
```